`PreModelSwitch` and `PostModelSwitch` are hook events that Claude Code, Anthropic's agentic coding tool, added in version 2.1.251. They concern a model switch, and hooks on these events can block the switch, confirm it, or annotate it. The same version also extended the existing `SessionStart` event: resume hooks began receiving two extra pieces of information, the session's staleness and the estimated re-cache cost.